Letting users sign in to claude.ai and fetch an export from inside Claude Desktop on third-party (3P) takes eight firewall entries: `storage.googleapis.com`, `api.anthropic.com`, `claude.ai`, `assets-proxy.anthropic.com`, `hcaptcha.com`, `*.hcaptcha.com`, `captcha.claudeusercontent.com`, and `challenges.cloudflare.com`. Single sign-on to claude.ai adds three more, which are `sso.claude.com`, `auth.workos.com`, and `api.workos.com`. The feature behind these entries is Import from claude.ai, which is on when the `claudeAiImport` setting has `enabled` set to `true`.